Two network secrets (API keys stored on a Claude Code cloud environment) can list the same host, but requests to that host won't carry both, because Anthropic's agent proxy sends just one. To learn whether a secret has been flagged, look at the environment's list of secrets. A flagged entry has a note underneath explaining why and how to respond, and the marker on that entry reads **Not sent**.